An MCP server that responds to Claude Code and to `curl` but fails in claude.ai with "Couldn't reach the MCP server" may be getting different DNS answers depending on who asks. Requests from the CLI and `curl` start on your machine. Requests from claude.ai start on Anthropic's servers, where the lookup may yield a private IP that Claude refuses. A hostname that resolves one way inside your network and another way outside it has what is known as split-horizon DNS.